**Briefing: Gradient Labs and Claude**

**Company profile.** Anthropic's customer case study lists Gradient Labs under the financial services industry. It gives the company size as small, the location as Europe and the product used as the Claude Platform.

**What it is building.** Gradient Labs is creating an AI-powered platform that handles customer support for financial institutions. The platform carries out standard operating procedures (SOPs) with the precision and reliability needed in highly regulated environments.

**Headline results.** The case study reported the following outcomes achieved with Claude:

- Resolution rates for automated customer support were 80-90%. A resolution here means that a query is handled end to end without human intervention.
- Customer satisfaction outcomes were as high as 98%.
- The company had the flexibility to automate almost 80% of tasks within customer support and operations functions.
- Its AI Agent platform was safe and compliant to work in regulated banks.

**Reading the figures.** The 80-90% figure concerns resolution rates, while the figure of almost 80% concerns the share of support and operations tasks that can be automated. The 98% satisfaction figure is the high end of outcomes. All of these numbers are as reported in Anthropic's case study.

**Beyond routine support.** According to the case study, having Claude as its core AI foundation allows Gradient Labs to tackle advanced customer operations use cases. Money laundering and fraud investigations are the examples given. The company continues refining its platform for complex scenarios while maintaining regulatory compliance and quality standards.